**I dispatched a shell command in Claude Code's agent view and its terminal host died. I figured pressing Enter would restart it like any other background session. Why doesn't it?**

Shell-command rows are handled differently from conversation sessions. When the host process that runs the terminal dies, such a row shows:

```text
terminal host process died — its output is gone; the command was not run again
```

Claude Code never reruns the command for you, and neither `Enter` in agent view nor `claude attach` restarts the row. From the shell, `claude attach` prints `This command's terminal host process died — its output is gone and the command was not run again`.

To rerun the command, dispatch it again yourself.